While reviewing a colleague's pull request to anthropic-sdk-python, a senior engineer sees a change in `_client.py` and looks at the top of the file for a notice saying whether a person or a tool wrote it. She finds nothing, and that absence settles nothing.

In this repository, the official Python SDK for the Claude API, everything outside the hand-written directories (`src/anthropic/lib/`, `examples/` and `tests/lib/`) comes from the code generator with custom code mixed in. Generated files carry no marker comment. Many of them contain hand-written methods, imports and whole blocks, and this includes core modules such as `_client.py` and `_base_client.py`. A file's location therefore doesn't show who owns a given line, and the reviewer has to ask that question of the changed lines themselves.